"Generalize", as the math-olympiad plugin's solver heuristics describe it, is Pólya's move known as the inventor's paradox. The idea is that a more ambitious problem sometimes has more structure than the original and is therefore easier to solve. The heuristics file, `solver_heuristics.md` in Anthropic's claude-plugins-official repository, gives an example: "Prove for all primes" might be harder than "prove for all integers" if the integer case has a clean induction.